A new operations engineer at a veterinary supply wholesaler inherits a Slack setup where Claude sits in dozens of channels, and nobody wrote down how it was configured. She needs an overview before changing anything.

An audit through the Claude Tag API, a beta for Claude Enterprise organizations only, gives her that overview in three parts. It shows which settings are in effect in each channel. It names the origin of each value, which can be the channel, its workspace, or the Slack defaults (organization-wide values set in claude.ai). It also shows where each Claude Tag Bundle is attached; a Bundle is a named set of access, such as connectors and repositories.

For the first two parts she reads channels with `include_inherited` set to `true`. For the third she lists each Bundle's targets. Some access and channels stay outside the API's lists, so she checks claude.ai too.